An agency builds a social media scheduling agent for a client on Claude Managed Agents (beta, header `managed-agents-2026-04-01`). Code in the agent's cloud sandbox, which has `limited` networking, sends vault requests to the Claude API using a key that the client supplied from its own organization. The requests fail with status 403, and the message begins:

```
The organization that sent this request is not allowed from this sandbox.
```

That wording marks a vault or vault credential request that failed because another organization owns the API key. It can appear with a perfectly valid key. Adding hostnames to `allowed_hosts` does not resolve it, and switching to `unrestricted` networking should be avoided because anything in the sandbox could then leave it. The agency should move these vault calls out of the sandbox.